**How to Search Logs with the Sumo Logic Plugin for Claude**

These steps describe the Log Search capability of the Sumo Logic plugin in the Claude marketplace.

1. **Check the account.** The plugin requires a Sumo Logic account with MCP Server access enabled. MCP is the Model Context Protocol, and this access is on by default.

2. **Authenticate.** The plugin supports OAuth 2.0. Its endpoints are regional and depend on the Sumo Logic deployment.

3. **Discover what the environment contains.** The plugin can list three kinds of things that help in building a targeted query, and each has its own tool:
   - Partitions are listed by `discovery___listPartitions`.
   - Custom fields are listed by `discovery___listCustomFields`.
   - Field extraction rules are listed by `discovery___listExtractionRules`.

   A request at this stage might read, "List the partitions and custom fields in my Sumo Logic environment."

4. **Run the query.** Sumo Logic queries are executed through a single tool, `log-search___runLogSearch`. Log Search offers time-range filtering, aggregation and auto-parsing. A request such as "Count the log messages in that partition over the last 24 hours" calls on two of these features, since it sets a time range and asks for an aggregate.

Steps 3 and 4 belong to the same capability in the plugin's listing, although their tools carry different prefixes: `discovery` for the three listing tools and `log-search` for the query tool.